**Looping over linked organizations for plugins and connectors**

Collecting plugins or connectors across a Claude Enterprise parent organization takes separate calls, because each read covers one organization. What a Compliance Access Key reaches depends on its setup. One covering the parent defaults to the linked organization where it was created, one restricted to a single organization can read nothing else, and one lacking its own organization has no default. To choose the target, which that last kind must always do, pass a UUID or `org_`-prefixed ID as `organization_id`. The Plugins API and the Connectors API (beta, header-gated, unavailable with HIPAA readiness enabled) treat it alike.